The `messages/count_tokens` endpoint of the Claude API takes the same structured list of inputs that is used to create a message. System prompts, tools, images and PDFs are all supported, although some specific inputs, such as URL-sourced images, are rejected. Its response holds the total number of input tokens in a field named `input_tokens`:

```json
{ "input_tokens": 14 }
```